Organizations that run Claude Desktop as a third-party (3P) deployment and leave `inferenceModels` unset can still choose which model a new chat, task or Code session begins with. Doing so may override a user's own model pick one time, and every device has to be updated before the key goes into a device profile. Version 20.24353.0 of Claude Desktop (2027-01-05) introduced the setting for this purpose, `defaultModel`.